Claude Managed Agents can use effort on three cloud platforms. Amazon Bedrock lists 17 models for it, Claude Platform on AWS lists 15, and Claude Models on Google Cloud (Anthropic managed) lists 18. Effort controls how many tokens Claude spends on a response, and in Managed Agents it is set as `effort` on the agent's model object or in a session's model override. The other cloud platforms list effort for the Messages API alone.